Diligence is one of the four Ds, alongside Delegation, Description and Discernment, in Claude Academy's AI Fluency for Educators course. When an educator creates learning materials with an AI assistant, Diligence covers four responsibilities: protecting sensitive data, verifying accuracy, checking for bias, and creating transparency about the role AI played. The course's exercises put these into practice, for example by asking educators to document how AI contributed to a slide deck.